**Q: I'm new to this. Some of our people sign in to Claude with an emailed link. Can I see those sign-ins? And what about when someone hooks up an integration?**

Both show up in the Claude Compliance API's activity feed at `GET /v1/compliance/activities`. Emailed-link sign-ins are called magic link sign-ins and have three types. `magic_link_login_initiated` is recorded when a user requests the sign-in email, `magic_link_login_succeeded` when a user signs in successfully with it, and `magic_link_login_failed` when an attempt fails. The initiated event tells you only that the email was requested, so use the succeeded type for actual sign-ins.

For integrations, `integration_user_connected` marks a user connecting to one and `integration_user_disconnected` marks a user disconnecting. Filter on any of these names with `activity_types[]`.